**Anthropic vets these artifact apps before installation, doesn't it? So it should be safe to give one full access to my machine.**

No, Anthropic doesn't review apps before you install them, and for that reason it advises giving full access only to apps you trust. In Claude's "Install as app" feature, the level named "Full computer access" lets an app ask to run programs and to read, change, or delete your files without asking each time. There is also a limit on which apps qualify: you can grant full access only to apps you made yourself or, on Team and Enterprise plans, to apps made by people in your organization.